Before approving a sprint, the lead of a school bus routing product checks runtimes. A Python 3.9 script drafts parent notices, and a Java 11 backend answers dispatcher questions with Claude. Both are about to connect to a local Model Context Protocol (MCP) server and would like ready-made type conversion.

Both runtimes are too old for the Anthropic SDK's client-side MCP helpers, the functions that convert MCP tools, prompts and resources into Claude API types. In Python the helpers come with the `mcp` extra, installed through `pip install "anthropic[mcp]"`, and that extra requires Python 3.10 or later. In Java they live in the separate `anthropic-java-mcp` artifact, which requires Java 17 or later.

The Java limit is easy to miss, since the base `anthropic-java` SDK supports Java 8 and the backend already calls Claude without trouble. The sprint needs two upgrades first.